A separate intent classifier is an added routing component that takes the customer's initial query in a Claude support chatbot and directs it onward. It is worth considering under one condition: the chatbot handles incredibly varied tasks. The component has a price, because the method requires one additional call to Claude, and that call can increase latency. A developer weighs the range of tasks against this possible extra delay when deciding whether to add it.